A production planner asks where a quote's machine time came from. The only routing he can find is for the part's previous revision.

The quote-build skill in Claude for Manufacturing derives hours per operation from a ladder, and tells Claude to read `reference/hours-ladder.md` before deriving any hour. The rungs, best available first, are:

1. A routing for this part and revision, cited.
2. Closed-job actuals not flagged `probable_standard`.
3. Geometry-derived hours from the confirmed estimate: the CAM path where Fusion and plant cutting data exist, and the feature path always.
4. First principles, naming what would firm the estimate up.

The planner's routing belongs to another revision, so it is superseded. Claude shows it as such and never prices from it. Each operation then takes its hours from the best rung that is available.